# Test plan: a chart endpoint backed by an MCP tool

**Under test.** A Python function asks `claude-opus-5-6` for a chart through the MCP connector (beta, Messages API), using a Model Context Protocol server that the team trusts. Trust is a precondition, because images reach Claude before this code can examine them.

```python
import anthropic

client = anthropic.Anthropic()

def fetch_images():
    response = client.beta.messages.create(
        model="claude-opus-5-6",
        max_tokens=4096,
        messages=[{"role": "user", "content": "Chart our revenue by quarter."}],
        mcp_servers=[{
            "type": "url",
            "url": "https://example-server.modelcontextprotocol.io/sse",
            "name": "example-mcp",
            "authorization_token": "YOUR_TOKEN",
        }],
        tools=[{"type": "mcp_toolset", "mcp_server_name": "example-mcp"}],
        betas=["mcp-client-2026-11-21"],
    )
    return [
        part
        for block in response.content if block.type == "mcp_tool_result"
        for part in block.content if part.type == "image"
    ]
```

**Case 1: normal result.** The result holds a `text` caption and an `image` block whose `source` has `type` `base64`, a `media_type` such as `image/png`, and `data`. Only the image is returned.

**Case 2: leading listing.** The response opens with `mcp_tool_listing` blocks. The function still finds the result, because it filters on `type`.

**Case 3: awkward images.** The tool sends an animated or very small image, a format outside JPEG, PNG, GIF and WebP, or images that are too large or too many. The API can omit these, so the test accepts either outcome.

**Case 4: settings.** Omission is also possible when tool result clearing is on, when the image comes after a fallback model takes over, when the request includes a tool or MCP server that the API recognizes as a health or finance service, and when the organization or workspace uses customer-managed encryption keys, Access Transparency, or zero data retention.

**Expected on omission.** A `text` block stands in for the image and the function raises no exception. Tests avoid asserting on that block's wording, which can change.